**Q: With TLS termination on in the Anthropic Sandbox Runtime on Windows, how do Node, Python and git learn which certificates to trust?**

They learn it from environment variables. The Anthropic Sandbox Runtime (srt) has an env-var trust layer that covers clients with their own TLS stack: msys2 `curl`, git on its OpenSSL backend, Node and Python. It passes the same trust bundle used on macOS and Linux into the Windows sandbox through variables such as these:

- `NODE_EXTRA_CA_CERTS`
- `SSL_CERT_FILE`
- `CURL_CA_BUNDLE`
- `GIT_SSL_CAINFO`
- `CARGO_HTTP_CAINFO`

A variable that points at a file only helps if the file can be opened, so srt also adds the bundle path to the session's `allowRead` grant, which lets the sandbox account read it.